A "pushy" description, in Agent Skills, is one that explicitly lists the contexts where the skill applies. Authors are advised to err on that side when writing the `description` field that agents use to decide whether to load a skill. The listed contexts should include cases where the user doesn't name the domain directly. A skill for analyzing CSV files, for example, can say that it applies "even if they don't explicitly mention 'CSV' or 'analysis.'"